# How to split a job into focused steps for Claude

This procedure is for developers building with the Claude API who want to turn a sprawling prompt into a chaining workflow, a series of smaller tasks completed in order.

## 1. Confirm that the job calls for it

Look for at least one sign: the task is complex and has multiple requirements, Claude consistently ignores some constraints in the long prompt, outputs need processing or validation between steps, or you want every interaction to stay focused and manageable.

## 2. Write the stages in order

Take a marketing tool that makes and publishes social media videos automatically. It begins by finding related trending topics on Twitter. Claude selects the most interesting one, then Claude researches it, then Claude writes a script for a short format video. An AI avatar and text-to-speech turn the script into a video, and the final stage posts that video to social media.

## 3. Give Claude one task per request

Selection, research and scriptwriting all use Claude, so merging them is tempting. Keep them apart. Focus is the key benefit of chaining over one big prompt: with one specific task in front of it, Claude can concentrate on doing it well instead of juggling several requirements simultaneously.

## 4. Separate writing from fixing

If generated text breaks your rules, add a revision step that provides the text and lists the corrections. This works for the same reason as step 3. Claude can focus entirely on revising and no longer has to balance creating content with adhering to constraints.